A beta or research preview label on a Claude feature is no guarantee that the feature will graduate to general availability. Some features offered under these labels go on to become a permanent part of Claude, while others never do. Anthropic sometimes removes features that don't work out, and this possibility exists at both stages.